An educator with pages of handwritten equations can get a formatted LaTeX document out of them without typesetting each formula manually. The instructor uploads photos of the notes to a Claude chat, describes the materials wanted, and Claude produces the LaTeX along with a PDF ready for students. Claude Academy teaches this workflow in its use case called "Create custom course materials," which uses a calculus chapter on integration techniques as the running example.